**Troubleshooting entries for `ant` and SDK clients on Claude Models on Google Cloud (Anthropic managed)**

These entries cover the Anthropic-operated Claude API accessed through a Google Cloud project.

*Requests land on the Claude API although the Google Cloud variables are set.* Check the `ant` version. Releases before 1.39.0 don't read these settings at all and may route calls to the Claude API. Install the latest, 1.43.0 or later; `ant apply` has its own version requirement as well.

*Only `GOOGLE_CLOUD_PROJECT` is exported and `ant` hasn't switched.* That variable can't trigger the change. Provide the project with `ANTHROPIC_GOOGLE_CLOUD_PROJECT` or `--google-cloud-project`, and the workspace with `ANTHROPIC_GOOGLE_CLOUD_WORKSPACE_ID` or `--google-cloud-workspace-id`; setting the location also switches it. Authenticate through `gcloud auth application-default login`, because `ant auth login` is not used here, and look for `Google Cloud` in the output of `ant auth status`.

*`ant` calls go to an unexpected host.* Look for a forgotten `ANTHROPIC_GOOGLE_CLOUD_BASE_URL` or `--google-cloud-base-url`. Either replaces the URL, and the replacement host receives the Google token. Unset it. `--base-url` and `ANTHROPIC_BASE_URL` have no effect on this platform.

*After clearing that variable, a beta SDK client raises an error.* A base URL was standing in for the workspace ID; with both absent, the client errors. Set `ANTHROPIC_GOOGLE_CLOUD_WORKSPACE_ID`. Paths under `/v1/organizations/` and the `/v1/user_profiles` routes are the ones that need no workspace.

*`ant beta:worker` doesn't work.* The command is unsupported on this platform.